**The Owner confirms the archive: next move on Docker Compose**

Word arrives that a compromised MCP tunnel in Claude Enterprise has been archived, and the stack on a Docker Compose host has to come down right away, ending any open calls. Before that confirmation, the engineer must leave it running. From the install's deployment directory, the command is:

```bash
docker compose down -t 0
```

Every additional project from that directory is stopped by name with `docker compose -p <name> down -t 0`. Log files not yet copied to a safe system are copied afterward.